Three severity levels cover six kinds of finding when the external github.com entries of the anthropics/claude-plugins-community marketplace are swept. At the top level, a single class, `identity_changed`, fails the run. The middle level, "Reported", holds three classes: `owner_missing`, `repo_moved` and `repo_missing`. Two more, `unbaselined` and `baseline_orphans`, carry the severity "Info". This classification belongs to the repository's `owner-liveness-sweep` action.